**Decision guide: which fallback handles which failure in the Zoom plugin's meeting architecture**

The partner-built Zoom plugin in anthropics/knowledge-work-plugins describes a distributed design for creating Zoom meetings. It names three fallback mechanisms and a queueing policy, and each one fits a different kind of trouble.

**Did a request fail in a retriable way?** For `429/5xx/network` failures, retry with exponential backoff plus jitter, meaning growing delays with a random addition. The `createMeetingCommand` example spells out its policy by status code:

```ts
const created = await retry(
  op,
  { retries: 4, baseMs: 300, maxMs: 5000 },
  (e) => [429, 500, 502, 503, 504].includes((e as any).status),
);
```

Only those five statuses are retried in the example.

**Is the Zoom API failing repeatedly?** Put a circuit breaker around that dependency. The example reports each outcome to the breaker. Success is recorded, the created meeting is cached under its idempotency key for 3600 seconds, and `meeting.created` is published. Failure is recorded and the error is rethrown.

**Has the breaker stopped allowing calls?** Switch to degraded mode. After first returning any cached result for the idempotency key, the example publishes the command to `meeting.create.delayed` for later processing and answers `{ accepted: true, mode: 'degraded_queued' }`.

**Are webhooks late or missing?** Run a reconciliation poller, the fallback for delayed or missed webhook delivery.

**Is load the concern?** Backpressure comes from queueing, and the design queues all webhook events and all meeting commands.

**Is a poison message in the queue?** Send it to a dead letter queue (DLQ).